**Q: If I tell Claude to put everyone who hit our pricing page into a sequence, will the Common Room plugin just fire it off? And how many times will I have to say yes?**

The plugin's contact-actions skill tells Claude never to run an action without the seller's approval. A single approval covers the audience (or the count and filter), the action, the destination, the sender and any edited messages. The request must also state what can't be undone for that destination. The skill gives this example of an approval request:

> "Enroll 214 contacts in **Pricing Intent — Q4** (Outreach), sending from jane@acme.com. This sends real emails on the sequence's schedule. Go ahead?"